**Q: Can Claude Code get its API key from a script of mine? And what happens if the script is slow or breaks?**

Configure the `apiKeyHelper` setting, which tells Claude Code to run a custom shell script that returns an API key.

Slowness and failure are reported differently. If the helper needs more than 10 seconds to return a key, Claude Code shows a warning notice in the prompt bar with the elapsed time. Seeing that notice regularly is a reason to check whether the script can be optimized.

When the script exits with an error, times out, or prints nothing, requests fail within three attempts with this message:

```text
Your apiKeyHelper script is failing
```